**Q: Aren't dictation and voice mode in Claude just two names for the same thing?**

They're separate features. Dictation turns your speech into text, so you can write a prompt by saying it instead of typing it. Voice mode is a full two-way conversation: you speak to Claude, and Claude speaks back to you.

Pick dictation when you only want to get a prompt into words without the keyboard, and voice mode when you want to hear Claude's replies as well. The two also differ in where they're offered. Claude Cowork has dictation but not voice mode, and when an Owner or Primary Owner on a Team or Enterprise plan turns off voice mode for the organization, dictation isn't turned off.